**Questions newcomers ask about Claude's text editor tool**

*Who designed this tool, and what is it for?*
Anthropic defines its schema. The text editor tool lets Claude view, create and edit text files through the Claude API. A supported model such as `claude-opus-5-6` can work on the files directly when debugging, fixing or improving code and other text documents, rather than only proposing changes for a person to copy in.

*Does Anthropic's server open my files?*
No. The text editor tool is client-side, which means it runs in your environment. Claude sends a `tool_use` content block, a structured request that names a command and its inputs. Your application does the actual reading or editing and sends the outcome back.

*Which commands can arrive in those requests?*
There are four: `view`, `str_replace`, `create` and `insert`. Your application needs handling code for all of them. A request to read a file looks like this:

```json
{
  "type": "tool_use",
  "id": "toolu_01A09q90qw90lq917835lq9",
  "name": "str_replace_based_edit_tool",
  "input": {
    "command": "view",
    "path": "primes.py"
  }
}
```

*Is the tool experimental?*
It is a stable feature. That status holds on the Claude API, on Microsoft Foundry, on Claude Platform on AWS, on Amazon Bedrock (the bedrock-runtime option included), and on Claude Models on Google Cloud in both the Anthropic managed and the Google managed forms.

*Is the tool limited to source code?*
Code is a common target, but the tool views and modifies text files in general, so other text documents are within scope too.